Waiting for a deploy to finish before asking for the release note holds up a draft that is wanted right away. A client can avoid that wait by running the deploy in the background and messaging the same agent, in the same session, while the deploy is under way. Claude Managed Agents provides this through async tools, which cover slow custom tools whose code runs on the client's side. The product is a beta, and `managed-agents-2026-04-01` is its beta header.